**Users sign in from the Claude add-in and get told Claude for Microsoft 365 isn't turned on for their organization. What did we miss?**

That message appears while the **Claude for Microsoft 365** switch in Claude for Government is off, and off is its default. The switch is under Product availability, and your agency's Claude for Government administrators are the ones who handle it. They can turn it on for everyone or for one group. Confirm the switch is on before the Microsoft 365 administrator deploys the add-in's manifest, so that users don't hit this message. Keep in mind that Claude for Microsoft 365 is in early access in Claude for Government; agencies request access through their Anthropic representative.